Release notes for a command-line backup tool go through a clumsy relay. A script checks the agent's draft, collects the problems into a string, and posts that string back as a new instruction. The maintainer wants the critique to reach the agent without this glue code.

An outcome in Claude Managed Agents (beta) has that relay built in. After a `user.define_outcome` event is sent, a grader evaluates the artifact, meaning the thing the agent produced, against the rubric of markdown criteria supplied with the event. The grader returns an explanation in one of two forms: a summary of which criteria passed or failed, or a confirmation that the artifact satisfies the rubric. That explanation is handed back to the agent as feedback for its next iteration.

If a draft fails "Every breaking change includes a migration step," the agent learns so from the grader's explanation, with no message from the maintainer's script.